Anthropic's earlier limited-access program for Claude Mythos models produced a reported count of at least 129,000 verified software vulnerabilities uncovered between April and July 2026. That figure came from a subset of the participating organizations, which reported it themselves. Anthropic cited the number on November 30, 2026, when it announced Claude Mythos 5.2 in AWS GovCloud (US).